**Tracer provider registration order in the Anthropic Java SDK**

A tracer provider is the OpenTelemetry object that creates spans (timed records of operations) and hands them to span processors. When you set up OpenTelemetry tracing for the Anthropic Java SDK, register the tracer provider before the first Claude API call that should be traced. In a typical setup, registration is followed by client creation and then by the calls:

```java
OpenTelemetrySdk.builder()
    .setTracerProvider(tracerProvider)
    .setPropagators(ContextPropagators.create(W3CTraceContextPropagator.getInstance()))
    .buildAndRegisterGlobal();

var client = AnthropicOkHttpClient.fromEnv();
// ... make calls ...
```